**Service catalog entry: Claude Managed Agents permission policies**

**Purpose.** Permission policies control which tool calls a Claude Managed Agents agent can run, across the agent toolset, MCP toolsets, and custom tools. The three types are `auto` (the server allows, denies, or asks), `always_ask` (every call waits for approval), and `always_allow` (no check).

**Where it is offered.** All models have the feature, in beta, on the Claude API, on Claude Platform on AWS, and on Claude Models on Google Cloud (Anthropic managed). Amazon Bedrock has it in beta for all models as well, with a caveat about defaults.

**Amazon Bedrock caveat.** When a request includes an agent toolset or an MCP toolset but gives it no permission policy, Bedrock assigns `auto`. Where `auto` isn't available, it assigns `always_ask`.

**Data handling.**

- HIPAA: not eligible. This holds for every Managed Agents sub-feature.
- Zero data retention (ZDR): not eligible. Self-hosted Managed Agents under Legacy ZDR are the one exception.
- Endpoints covered by both statuses: `/v1/agents`, `/v1/sessions`, `/v1/environments`.

**When another feature fits better.** A policy governs when an enabled tool runs, so some requests belong elsewhere.

- A team that wants its agent to have reusable expertise for a domain-specific workflow should attach Skills, which are filesystem-based.
- A team that wants a tool gone from the agent altogether should disable the tool.

**Changing a policy.** Policies live in the agent's `tools` configuration. An update to the agent applies to sessions created afterward, and an existing session changes only when you update that session's tools.